**Decision guide: which document Skill, and how to prompt it**

Anthropic provides Skills that let Claude generate business files through the API. The Claude Cookbook notebook "Claude Skills for financial applications" (October 15, 2025; Python, model `claude-sonnet-5-5`) uses three of them, each requested with `"type": "anthropic"` and `"version": "latest"`, and it shapes the prompt differently for each.

**If you need calculations and charts, use `xlsx` and write the prompt sheet by sheet.** The notebook names a "Quarterly KPIs" sheet and lists what belongs on it: quarter-over-quarter growth, average and total rows, conditional formatting for trends, a line chart of revenue and a column chart of customer count. A second sheet, "YoY Comparison", sets Q4 2024 against Q4 2023, calculates percentage changes and highlights improvements.

**If you need a presentation, use `pptx` and write the prompt slide by slide.** Begin with the number of slides. Then give each slide's title and its subtitle, metrics, bullets or chart type, and finish with a design note:

```text
Create a 3-slide quarterly metrics summary presentation:
Slide 1:
- Title: "Q4 2024 Metrics Summary"
- Subtitle: "Automated Reporting Pipeline Demo"
...
Clean, data-focused design.
```

**If you need a formal report, use `pdf` and supply the text itself.** The notebook's prompt holds the whole document, arranged under headings such as EXECUTIVE SUMMARY, KEY METRICS and NEXT STEPS. Its last line is a formatting instruction: "Format as a professional technical document."

| Deliverable | `skill_id` | Unit of the prompt |
|---|---|---|
| Excel workbook | `xlsx` | sheet |
| PowerPoint presentation | `pptx` | slide |
| PDF document | `pdf` | headed block of finished text |